**Q: I thought of revoking an App Attest integration as a pause button: switch it off during an incident, switch it back on later. Right?**

No, revocation is permanent. It exists to stop a compromised or retired iOS or macOS app from reaching the Claude API. Once you revoke the app integration (the app's registration in the Claude Console), its outstanding tokens are revoked and devices can't request new ones. This applies to every bundle ID in the integration.

Getting the app working again takes two steps. Create a new app integration, then update the app so that it uses the new integration's client ID. Factor that app update into your incident plan.